**Go/no-go gates to pass before any host is allowed**

Enabling workload authorization grants (beta) in self-hosted Claude Managed Agents means allowing new hosts so that the server can fetch per-agent OAuth tokens and call a protected MCP server. Allowing a host carries risk: whoever can save an agent or start a session can aim MCP requests at any path on the allowed hosts and ports, and the `urls` setting under `agent_identity.wag.authorization_servers` offers no protection against that. Once you have access, the operator runs gates 2 to 4 for every MCP server.

**Gate 1: access.** Go if your Claude Console organization already has self-hosted Claude Managed Agents; sign in and switch to it. Otherwise, request access from your Anthropic account team.

**Gate 2: the other owners are ready.** Go once the owner of the authorization server and the owner of the MCP server have set up their servers to accept grants.

**Gate 3: ports.** A port where some service trusts requests from your network must never be allowed. Go only when both owners confirm that no port needed for grants has such a service. One missing confirmation is a no-go: the standard steps do not cover your case, and the documentation in your release's archive describes other ways to protect that service.

**Gate 4: the steps fit your server.** Make an API call that lists agents and open a server's `info`-level log. Go if the `request` line for `/v1/agents` has status `200` and lacks a `workspace` field. A missing line or a different status calls for a retry after you correct the call or the log level. A `workspace` field is a no-go, because the steps can then open other hosts; turn to the `config.mcp.allowed_hostnames` rules in the archive's documentation.